A fiction writing app lets subscribers ask for help with thriller plots. Its code expects every request to yield a usable passage and has no path for the case where the model declines. The developer is upgrading the app's Messages API calls to Claude Opus 5.6.

Two tasks fit here: plan for refusals, and set up a fallback. A refusal is the model declining a request, so the app needs defined behavior for that outcome. Both tasks are on the Claude Opus 5.6 migration checklist for every starting model, including Claude Opus 5.5, earlier Opus models, and Claude Sonnet 5 or later.

Teams coming from Claude Sonnet 5.5 or Claude Sonnet 5.6 have an extra step when configuring this: any Sonnet model that they name as a fallback or as an advisor needs to be replaced.